**Q: I've tightened the wording of my skill's validation steps several times. For checks that really must hold, is there something sturdier than written instructions?**

For critical validations, Anthropic's "The Complete Guide to Building Skills for Claude" suggests that you consider bundling a script with the skill, so that the checks are performed programmatically instead of relying on language instructions. The guide labels this an advanced technique and gives its reasoning in one line: "Code is deterministic; language interpretation isn't."

The suggestion appears in the troubleshooting advice for a skill that loads but whose instructions Claude doesn't follow. For examples of the pattern, the guide points to the Office skills.